**What to do with a blank reply mid-job**

A museum's cataloguing tool starts a slow image scan, tells Claude that the scan is underway, and occasionally gets back a response with nothing in it. The developer wonders whether to save it or quit.

In a loop for async tools (tools answered with a running result now and a final one later) on the Claude Messages API, the empty response stays out of `messages` and the loop carries on. Since no response follows the previous results, the next results merge into that same `user` message. Anthropic's Python sample, which uses `claude-opus-5-6`, guards the append, with `last_results` tracking the unanswered results:

```python
if content:
    messages.append({"role": "assistant", "content": content})
    last_results.clear()
```

The merge also happens when the loop stops before storing a response, either after an error or after a response that stopped early. The running calls are then ended, and their results join the previous results message.